A nightly job written by Callum is supposed to copy all of his organization's invitations into a reporting table. To continue past the first batch, he has been digging the final element out of the results and extracting its ID himself.

The Claude API's List Invites endpoint, `GET /v1/organizations/invites`, already hands him that value. In each response, `last_id` is the last ID in the `data` list, and passing it as `after_id` fetches the next page. In the other direction, `first_id` is the first ID in `data`, and passing it as `before_id` fetches the previous page.

Callum's loop becomes short: make a request, store `data`, and while `has_more` is true, repeat with `after_id` set to the `last_id` he just received. Both `first_id` and `last_id` can be null, so his code checks for that before reusing them.